**Reading exact token usage after a Claude request in Python**

Each night, a language-tutoring app estimates how much its practice conversations consumed by counting words and multiplying by a guessed factor. The developer doesn't trust the result and would like real numbers.

The Anthropic Python SDK already returns them. Every message that comes back from `client.messages.create()` has a `usage` property with the exact usage for that request, measured in tokens and split into what went in and what came out:

```python
from anthropic import Anthropic

client = Anthropic()

message = client.messages.create(
    max_tokens=1024,
    messages=[{"role": "user", "content": "Correct this sentence: Yo soy cansado."}],
    model="claude-opus-5-6",
)
print(message.usage)
```

The output has the form `Usage(input_tokens=25, output_tokens=13)`, with numbers that depend on the request. Because `usage` is part of the response, it describes a request that has already been made. The tutoring app can record it after each call and retire the word-count formula.